**My first result reads "Job 7 submitted successfully" and has `status: "running"`. Could that upbeat wording close the call?**

The call stays open. The Claude API goes by the `status` field of the `tool_result` block: `running` means that the call is still in progress and accepts more results. The reverse also holds. Omit `status` from the first result and it is final, whatever `content` says, so no late result is accepted for that call.

It's still best to state in `content` that the work is unfinished:

```json
{
  "type": "tool_result",
  "tool_use_id": "toolu_01",
  "content": "Submitted job 7. It is still running.",
  "status": "running"
}
```

This applies to calls to custom tools on a model that supports async tools, and a request containing a running result must have the wait tool in `tools`.